# The Eligibility Lists endpoints in the Claude API

Eligibility Lists belong to the beta User Profiles area of the Claude API. An eligibility list exists in versions, each version has an ID and a file, and three GET operations under `/v1/user_profiles/eligibility_lists` give access to them. Access is restricted: only platforms that Anthropic has approved for this can call any of the three.

```
GET /v1/user_profiles/eligibility_lists
GET /v1/user_profiles/eligibility_lists/{eligibility_list_id}
GET /v1/user_profiles/eligibility_lists/{eligibility_list_id}/content
```

The first path is List Eligibility Lists. It works at the level of a whole list, which the caller names with the `policy` parameter, and it returns that list's versions ordered newest first.

The second path, Get Eligibility List, narrows the view to a single version. The `eligibility_list_id` in the path selects the version that is read.

Adding `/content` to that path gives the third operation, Download Eligibility List. Where Get reads a version, Download fetches the file belonging to that version.

The paths grow longer as the target becomes more specific. The bare path covers all versions of the list named by `policy`, the path with an ID covers one version, and the path ending in `/content` covers one version's file. The approval requirement does not change along the way, so a platform without Anthropic's approval for this cannot list, read or download.